A 409 when adding a credential to a Claude Managed Agents vault (beta) indicates that an active credential in that same vault already uses the key. Pointing a credential at another MCP server, or renaming its environment variable, cannot be done by editing; archive the old credential and create a replacement. The fields subject to these uniqueness and immutability rules are `mcp_server_url` on MCP credentials and `secret_name` on environment variable credentials.